The `/ip-clause-review` skill in Anthropic's claude-for-legal repository instructs Claude to "Edit at the smallest possible granularity" when proposing redlines, the marked-up changes to contract text. Its reasoning is that a redline is a negotiation artifact, not a rewrite. Wholesale clause replacement is aggressive, forces the counterparty to re-read the whole clause and discards drafting that was fine. Surgical edits signal "we have specific asks" and are faster to read, understand and accept.